**`command` in an `sshHostCommands` entry (Claude Desktop)**

The `command` field of an `sshHostCommands` entry tells Claude Desktop what to run when a user asks for a new remote machine. An administrator sets it to a program and its arguments, and that program must create the machine and print the host to connect to. Desktop runs the command on the user's computer, saves an SSH connection to the printed host, and connects.

```json
{
  "sshHostCommands": [
    {
      "id": "devbox",
      "name": "Dev box",
      "command": "acme-dev create",
      "startDirectory": "~/project"
    }
  ]
}
```

In this macOS and Linux example, `acme-dev create` is a placeholder for the organization's own tool.